How does a Python program tell Claude which fields its answer must have? With structured outputs on the Claude API, where the response follows a schema sent with the request, it declares them in a subclass of Pydantic's `BaseModel`:

```python
from pydantic import BaseModel


class Classification(BaseModel):
    category: str
    confidence: float
    tags: list[str]
    sentiment: str
```

The class then goes into the Python SDK call as it is:

```python
client = Anthropic()
response = client.messages.parse(
    model="claude-opus-5-6",
    max_tokens=1024,
    output_format=Classification,
    messages=[{"role": "user", "content": "Classify this feedback: Friendly staff, long wait."}],
)
```

The argument of `client.messages.parse()` that receives it is `output_format`.